Holding authority in just one place isn't enough to link a cloud account to an Anthropic organization. The cloud setup calls for a Google Cloud project owner, an AWS account admin, or, on Azure, a directory admin and subscription owner. The Verification Portal work calls for a qualifying role across all organizations linked to yours there. Qualifying means Owner or Primary Owner on a Claude Team or Claude Enterprise plan, or Admin in the Claude Console.